**Sessions losing their model or permission mode after an auto-update**

Returning to Claude Code's agent view after about an hour away could, before v2.1.274, mean newly dispatched sessions lacked the defaults you had chosen. The view can relaunch itself onto a new build following an auto-update, and only `--cwd` plus configuration flags like `--mcp-config` and `--settings` survived that relaunch. Claude Code v2.1.274 fixed this for the research-preview feature by preserving the dispatch defaults given at open time: `--agent`, `--model`, `--effort`, `--permission-mode`, and `--allow-dangerously-skip-permissions`.